**`thinking: {"type": "adaptive"}` with Claude Opus 4.8 as fallback**

Setting `thinking` to `adaptive` keeps thinking on when your own retry lands on Claude Opus 4.8, which runs without thinking if the request has no `thinking` field.

```json
"thinking": {"type": "adaptive"}
```

Send the setting on the first request as well as on the retry. A retry that carries a credit token to redeem fallback credit must match the refused request, and introducing the field only at retry time fails that match.